Model selection is one way to reduce latency in an application built on Claude. Anthropic offers several Claude models whose capabilities and performance characteristics differ, and guidance from July 2024 advised picking the one that matches the specific need. The chosen model sets the balance between how fast responses arrive and the quality of the output.